Two things need Anthropic's review before an MCP connector can offer Claude as a sign-in option: the OAuth app and the sign-in option itself. A developer normally submits the option once the app is live, though a joint submission is possible when the Claude Console offers one. Ahead of those two submissions come creating the OAuth app, writing the sign-in code and testing the connector. Together these make up the five setup steps for signing in with Claude, which is in beta.